A canceled or broken download needs reporting just as a new one does. In the browser use tool on the Claude API (`browser_toolset_20260801`), both reports are `state_changes` entries in a `browser_state` block. For the beginning, give your `download_id` and the post-redirect `url` on the triggering call's result; that entry's type is `download_started`. For failure or cancellation, give `download_id`, `url` and, when the browser supplies a reason, `error`; that type is `download_failed`, shown here without the optional field:

```json
{
  "type": "download_failed",
  "download_id": "dl-1",
  "url": "https://example.com/pricing/price-list.csv"
}
```